**Bringing the most-used plugins and skills to the top**

When an Owner of a Claude Team or Enterprise organization wants the most-used plugins and skills at the top of the organization's list, a sort option handles it. In **Organization settings**, open the **Inventory** tab, or the **Plugins** page in the layout with a **Library** group, then set **Sort** to **Most users**.